**The `anthropic_organization_users` data source in the Anthropic Terraform provider**

The Anthropic Terraform provider, kept in the GitHub repository anthropics/terraform-provider-anthropic, manages an Anthropic organization and its Claude Managed Agents resources as code. It is in public beta, and Anthropic warns that continued development may bring breaking changes that require configuration updates. One of its data sources is `anthropic_organization_users`. A Terraform data source reads existing information for use in a configuration, and this one reads the users of an Anthropic organization.

Its schema has two halves: arguments that the configuration may set, and a result that the configuration can only read.

None of the three arguments is required. `email` is a String that filters by user email. `max_items` is a Number that caps how many items are fetched. `roles` is a List of String that filters by organization role. Because all three are optional, an empty block is valid:

```hcl
data "anthropic_organization_users" "everyone" {}
```

The result arrives in `items`, a read-only attributes list. Every entry in it describes a user through five attributes, all of them read-only Strings:

- `id` holds the ID of the user.
- `name` holds the user's name.
- `email` holds the user's email.
- `role` holds the user's organization role.
- `added_at` holds an RFC 3339 datetime string indicating when the user joined the organization.

The name `email` appears on both sides of the schema. At the top level it is an optional filter that the configuration supplies, and inside `items` it is a read-only value that describes a returned user. The role names differ by one letter: the filter is the plural `roles`, and the returned attribute is the singular `role`.